Alerts and tracks are the two ways a legal team can monitor matters from Claude when it uses the Bloomberg Law plugin. Besides monitoring, the same plugin lets users pull up docket details and information about filings, and it can surface litigation insights. It appears in the Claude marketplace and draws on a collection of federal and state court dockets.